The Model Context Protocol (MCP) appears in Anthropic's guide "The AI investment firm" as the means by which connectors link Claude to Snowflake, Databricks, and an investment firm's own systems. The guide lists these connectors in addition to the ones that Anthropic's financial services plugins add for data providers such as FactSet and S&P Global.